**When an MCP server must answer 403 Forbidden**

An HTTP 403 Forbidden response is mandatory for a Model Context Protocol (MCP) server on Streamable HTTP, revision 2026-07-28, when a connection carries an origin value that is present but not valid. The server is allowed, though not required, to put a JSON-RPC error response without an `id` in the body. This rejection is a defense against DNS rebinding attacks, and it comes from a check that servers MUST run on every incoming connection: validation of the `Origin` header.